**An unfamiliar token in a worker's traffic**

A developer at a language-tutoring company watches the traffic of the process that runs her agent's scripts. Each job arrives with a token that nobody on the team created, and she wonders whether the model vendor supplied it.

It didn't. In self-hosted Claude Managed Agents, that process is a worker, a program that takes work from the server and runs the agent's shell and file tools. The server generates the token itself and hands it to the worker with each piece of work.

Anthropic issues none of the credentials that the server accepts, and it holds none of them. When she lists the credentials in her deployment, each one belongs to one of three groups:

* Credentials that her team set or created
* Credentials that her identity provider issued
* Credentials that the server generated itself, like this token